**Troubleshooting event handling in Go for Claude Managed Agents**

These entries cover the beta Managed Agents API in the Go SDK, where a session reports its activity as events.

**The interface shows no partial text while the agent writes.** Live previews, the incremental deltas of an agent message, are requested at the moment the stream is opened. Confirm that the stream parameters include:

```go
EventDeltas: []anthropic.BetaManagedAgentsDeltaType{"agent.message"},
```

**Preview text is being stitched together by hand, or the accumulator sees only some events.** The SDK includes an assembler, `anthropic.BetaManagedAgentsEventAccumulator`. Declare it once, outside the loop, and feed it the whole stream:

```go
var acc anthropic.BetaManagedAgentsEventAccumulator
for stream.Next() {
    event := stream.Current()
    acc.Accumulate(event)
}
```

`Accumulate` belongs on every event, whatever its type. For an `event_delta`, call `acc.AgentMessageText(event.EventID)` to get everything written so far.

**A polling loop ends and no error is ever reported.** The iterator from `client.Beta.Sessions.Events.ListAutoPaging(ctx, session.ID, anthropic.BetaSessionEventListParams{})` is driven by `iter.Next()` and read through `iter.Current()`, whose events offer `Type` and `ID`. Errors are retrieved from `iter.Err()`, so test it after the loop finishes.

**A custom tool result does not compile when given a string.** For tools your application runs itself, the result's `Content` is a slice of union values. Text has to be wrapped as a block:

```go
Content: []anthropic.BetaManagedAgentsUserCustomToolResultEventParamsContentUnion{{
    OfText: &anthropic.BetaManagedAgentsTextBlockParam{Text: "All 42 tests passed."},
}},
```